**Will Claude Fable 5.1 cut down parallel calls for all my tools?**

A colleague warned me that Claude Fable 5.1 parallelizes less across the board. We run a plain function-calling endpoint and also a long-running bash and text editor harness. Are both hit?

**Answer:** Not both. Standard function calling on Claude Fable 5.1 is unaffected, so your plain endpoint isn't the concern. The harness may be. Claude Fable 5.1 may issue fewer parallel tool calls (several calls in one response) than earlier models, and the difference is most noticeable in long agent loops where the next reads are only implied. Custom coding agents, bash and text editor harnesses, and computer use are that kind of workload. For the harness, add an instruction telling the model to batch independent tool calls in the agent loop.